**Downloading a Zoom recording file needs authentication**

Because links handed back in Zoom recording resources are not public by default, a download has to carry credentials. The rule given in the zoom-mcp skill of the partner-built Zoom plugin for Claude covers the case where a recording resource from the Zoom MCP server contains a direct URL: the request for that URL should present the same bearer token that was used to obtain the resource.